**Fields inside `external_user_details` in the example response**

`external_user_details` holds the details that a platform states about the entity behind a user profile. In the example 200 response of the Claude API's Update User Profile endpoint (`POST /v1/user_profiles/{user_profile_id}`), it contains seven fields: `account_status`, `country`, `email_hash`, `entity_type`, `name_hash`, `onboarded_at` and `reference_id`. The two hash fields are null in that example.

```json
{
  "external_user_details": {
    "account_status": "active",
    "country": "US",
    "email_hash": null,
    "entity_type": "business",
    "name_hash": null,
    "onboarded_at": "2024-11-02T08:15:00Z",
    "reference_id": "user_12345"
  }
}
```